Tom, a secondary school geography teacher, has watched a video on teaching sustained AI conversation and now needs something he can use in class. He has a short gap between periods and is about to open a blank chat to brainstorm a new topic.

Claude Academy's Teaching AI Fluency course has an exercise for this in its lesson on the Description-Discernment loop, the craft of building shared context with AI over many exchanges. The exercise is called "Creating Your Loop Scenario", is estimated at 10 minutes, and helps create a concrete lesson plan. It does not start from a blank chat. Tom continues the conversation from Exercise 2 and tells his AI partner that he is designing a lesson focused on the Description-Discernment loop, based on the same scenario as in the previous exercise.